**`hooks` and `statusLine` in the Enterprise Admin Console JSON**

`hooks` and `statusLine` are settings that an admin can add to the JSON on the Enterprise Admin Console's **Claude Code** page. Each one runs commands on the developer's computer, and Claude Code does so without asking the developer first. A value that was saved earlier for either setting starts to apply as soon as a developer has Claude Code 2.1.336 or later. For that reason, admins should inspect the JSON on the **Claude Code** page and also the JSON in each group's policy.